In Claude Desktop on third-party (3P), the person who is signed in to the app does not determine how Claude tab conversations are scoped on disk. The scope comes from the organization ID together with the `ant-did` device identifier, a random value stored in a file of that name. Every session is saved as a `local_<uuid>.json` file plus its own working directory, and all of this history lives in the `local-agent-mode-sessions/` folder of the application-data directory.